**Outside users are refused on Claude's approval page**

A person who doesn't belong to your Claude Console organization tries to sign in with Claude (a beta service) and reads a message like "Can't sign in to Example". Resolve it by opening the OAuth app to other people. An app that Anthropic already approved accepts anyone after a few minutes, while an unapproved one admits test users alone until approval comes. The message traces back to the app's **Who can link** setting being restricted to your organization.